**I'm new to the Zoom Meeting SDK on Android and writing in Kotlin. Where do I even get hold of whatever controls breakout rooms?**

Start from the SDK instance. The Zoom plugin's breakout rooms reference (partner-built, in anthropics/knowledge-work-plugins) gets the breakout room controller from `ZoomSDK.getInstance().meetingService?.inMeetingBreakoutRoomController`. That controller gives you two helpers with separate roles: `getCreatorHelper()` returns the one used to create rooms, and `getAdminHelper()` returns the one used to manage them.

```kotlin
import us.zoom.sdk.ZoomSDK

val zoomSDK = ZoomSDK.getInstance()
val meetingService = zoomSDK.meetingService
val boController = meetingService?.inMeetingBreakoutRoomController

// Get creator (for creating rooms)
val creator = boController?.getCreatorHelper()

// Get admin (for managing rooms)
val admin = boController?.getAdminHelper()
```